`has_more`, `first_id`, and `last_id` are the response fields that some Claude API list endpoints return in place of `next_page`. These endpoints are the Message Batches API, the Models API, and several Admin API endpoints. On the request side they take the `after_id` and `before_id` query parameters instead of `page`. Each endpoint's reference page gives its exact pagination fields.